"How do we try something that isn't in the regular API yet?" asks the founder of a startup that checks translated board game rulebooks. She has heard that one Claude agent can direct many others through a large job, and she doesn't know how a developer opts in to a capability this new.

Claude Platform uses beta headers for this. A beta header gives access to experimental features and new model capabilities before they become part of the standard API. The capability she heard about is dynamic workflows in Claude Managed Agents, which lets an agent write and start a program that runs many agents and combines what they return. It is in beta on every model, and the header it requires is `managed-agents-2026-04-01`.

Her developer adds that header to the Managed Agents requests and enables the feature through the `workflows` setting in the agent's `multiagent` block.